**Q: My `@tool` function is written. How do I register it, and what name goes in `allowed_tools`: the server name or the function name?**

Neither. In the Claude Agent SDK for Python, the entry combines the `mcp_servers` key with the name given to `@tool`:

```python
from claude_agent_sdk import tool, create_sdk_mcp_server, ClaudeAgentOptions

@tool("greet", "Greet a user", {"name": str})
async def greet_user(args):
    return {"content": [{"type": "text", "text": f"Hello, {args['name']}!"}]}

server = create_sdk_mcp_server(name="my-tools", version="1.0.0", tools=[greet_user])

options = ClaudeAgentOptions(
    mcp_servers={"tools": server},
    allowed_tools=["mcp__tools__greet"]
)
```

`create_sdk_mcp_server` builds an in-process MCP server holding your tool. The key is `tools` and the tool's name is `greet`, which gives `mcp__tools__greet`. The server name `my-tools` and the function name `greet_user` do not appear in it.

The `allowed_tools` entry pre-approves the tool so it runs without a permission prompt. It does not control tool availability. Pass `options` to `ClaudeSDKClient` to use the tool.